The tag `[UNCERTAIN — past frequency is not a prediction]` is what a law student is meant to see beside any statement like "this is definitely on the exam" when cramming with Anthropic's claude-for-legal Law Student plugin. The reason lies in where the high-yield ranking comes from: MBE/MEE subject frequency across several years of bar exam releases, which describes past exams only. The instruction to attach the tag is given to Claude in the `study-plan` skill, for its cram mode.